# Decision guide: what to ask Claude after the renovation plan exists

Claude has turned your inspiration images into a renovation spreadsheet. The next move depends on what you are unsure about.

| Your situation | What to use in Claude |
|---|---|
| You are close to ordering and doubt a product | Research |
| You need bids from contractors | A contractor brief document |
| You don't know the order of work | An installation sequence walkthrough |
| The job will run for weeks | A Project |

**Choose Research before committing money.** Claude's Research feature helps you learn more about products and materials ahead of a purchase. For quartz countertop brands, you might ask what contractors say about installation issues, whether staining or etching complaints are common after a few years, and whether any brand has had quality problems or recalls.

**Choose a brief when other people must act on the plan.** Claude can combine spreadsheets, images, and style guides into one structured document. A brief meant to draw accurate bids can include the style breakdown, selected materials with specs and sources, budget allocation by category, must-haves versus flexible items, and key questions for the contractor.

**Choose a sequence walkthrough when timing is the worry.** Working from your spreadsheet, Claude can map what happens first, what depends on an earlier step, and where contractors wait on one another. It can also explain what a setback like cabinets arriving three weeks late does to the timeline.

**Choose a Project for continuity.** With the style guide, material selections, and budget decisions saved in the project's files, later questions need no re-explaining, and decisions, quotes, and progress stay organized.